**Reading current impact on stakeholder-facing groupings in PagerDuty**

To report the current impact state of PagerDuty's stakeholder-facing, business-level groupings, call `GET /business_services/impacts`. To see which status dashboards are configured, call `GET /status_dashboards`. The groupings in question are business services, which are listed or created with `GET/POST /business_services` and read, updated or deleted one at a time with `GET/PUT/DELETE /business_services/{id}`. The pagerduty-api skill reference in Anthropic's claude-tag-plugins repository lists each of these endpoints.

```
GET /business_services/impacts
```